A support lead at a small software company records short walkthrough videos in Tella whenever customers keep asking the same question. She already works with Claude for much of her day and wonders whether it can also help her edit those recordings.

Tella has a plugin for this in the Claude marketplace, listed at claude.com/marketplace/plugins/tella. Its stated purpose is to let people edit their Tella videos with Claude. According to the listing, the plugin has two parts. First, it connects the Tella MCP server. Second, it adds skills for video work, such as removing mistakes and making auto cuts. For the support lead, the place to start is that marketplace page, where the plugin appears under the name Tella.